A bicycle parts wholesaler tags its price sheets in Microsoft Purview, and a developer is building a catalog of the files that colleagues share with Claude. She guesses each file's classification from its file name, which often fails.

The Compliance API can supply the real value. On December 9, 2026, it added Microsoft Purview sensitivity labels (MIP labels) in beta for Claude Enterprise organizations. The labels surface in these places:

- The Activity Feed shows the labels of files that members upload to a chat or a project.
- The file metadata and chat messages endpoints can return the labels of files in chats.

For uploads to projects, the catalog therefore reads the Activity Feed, and for files in chats it can use either route. A separate change landed the same day: Security center left beta for Claude Enterprise organizations.